A data analyst named Tobias pastes a huge query result into a fresh Claude Code session and is told the context limit has been reached. His habit is to quit and lose everything, but two commands handle this `Prompt is too long` error. `/compact` summarizes earlier turns and frees space, and `/clear` starts fresh.

Tobias tries `/compact` and gets:

```text
Not enough messages to compact.
```

That answer means the conversation is a single exchange with nothing earlier to summarize. The space is taken by his one prompt and by what Claude Code sends with every request. He should run `/clear` and resend with less pasted text or smaller attachments. He can also shrink the overhead by reducing tool definitions, for example with `/mcp disable <name>` for unused MCP servers, and by trimming `CLAUDE.md` memory files.